A finance systems manager is drafting a rollout plan with three assumptions: she will spin up a Claude organization for a new department herself, invoices will be reorganized, and a developer organization purchased through the AWS marketplace will join the rest.

Claude centralized management, which gives a company's parent organization a console at admin.claude.com, is in beta on Enterprise plans, and all three assumptions run into beta limits. New child organizations, the individual Claude organizations under the parent, go through the account team, with no self-serve option. Invoicing doesn't change on enrollment. Claude Platform organizations bought through the AWS or Azure marketplace can't join a parent organization. Her corrected plan has her contacting the account team about the new department, leaving the invoice process as it is, and keeping the marketplace organization outside the parent.